After teaching an afternoon seminar, a graduate student returns to the terminal where he had been working through data-analysis scripts with Claude Code for hours. A line he didn't expect has appeared, and he wants to know what happened while he was away:

```
Compacted while idle, before the prompt cache expired
```

This line is how Claude Code reports idle compaction. A line that starts with "Compacted while idle" means that Claude Code compacted, or summarized, the long conversation during his absence. By default this happens to a conversation of 200K tokens or more after about 54 minutes idle.

The second half of the line explains the timing. The prompt cache expires after one hour, and Claude Code compacts just ahead of that, so his next message doesn't have to reprocess all of the conversation.